The clean-data-xls skill in Anthropic's anthropics/financial-services repository prefers formulas over hardcoded cleaned values. Where the cleaned output can be expressed as a formula, Claude is told to write it in an adjacent helper column instead of computing the result in Python and overwriting the original. The skill's examples are:

```
=TRIM(A2)
=VALUE(SUBSTITUTE(B2,"$",""))
=UPPER(C2)
=DATEVALUE(D2)
```

Its stated reason is that this keeps the transformation transparent and auditable.